A clean 400 displayed in the error box is what Anthropic's computer use demo should produce when an older model is combined with a newer tool version; a crash is not the expected outcome. Two other checks accompany that one: changing models mid-session, and setting the Thinking control to Off ahead of the first message. Together they are the probes suggested by the `verify` skill, located in the computer-use-demo directory of the claude-quickstarts repository.